**I tried to connect my work account to my personal Claude and got "This corporate identity belongs to an Enterprise that manages access through their own Claude account." What does that mean?**

The service account you're connecting uses an email address on a domain that an Enterprise organization has verified, and that organization restricts connections to its own Claude accounts. Your personal Claude account is outside the organization, so the connector is refused.

To use the connection, sign in to your organization's Claude account and connect the service there. If you don't have a Claude account in that organization, contact your admin for access.